**I detect rewind failures by matching "Failed to rewind: " in the error text, and that match stopped working. Isn't that prefix always there?**

It isn't anymore. Claude Agent SDK for TypeScript 0.3.337 changed the error of a failed `rewindFiles()` so that it holds the reason alone, without "Failed to rewind: " in front.

Code that searches for the prefix won't find it on 0.3.337, so update that match, along with any tests that compare the full string. Logic that stripped the prefix is no longer needed. If you show the `rewindFiles()` error to users and want a lead-in before the reason, add your own wording.